**Are more of the user's messages still waiting?**

Users of Mei's tutoring app often type several questions in a row while the agent is still working. When an answer finishes, her interface shows "Ready", even though other questions haven't been handled. She considered keeping her own tally of pending messages.

The TypeScript Agent SDK reports that number on `SDKResultMessage`, the final result message of a turn. Its optional `queued_turn_count` field tells how many messages her app sent with `origin: { kind: "human" }` were still waiting at the moment Claude Code produced the result. The count covers messages sent with that origin, so Mei should set it on what her students type.

```typescript
// inside the loop over query() messages
if (message.type === "result" && (message.queued_turn_count ?? 0) > 0) {
  console.log(`${message.queued_turn_count} more message(s) waiting`);
}
```

The field exists on both the success and error forms of the result.